`top_k`, `top_p` and `temperature` have no place in a request to Claude Fable 5.2 (`claude-fable-5-2`). These three are the sampling parameters, and Anthropic's guidance for this model is to omit every one of them. The practical reason is that certain values of these parameters make the request fail with a 400 error. Leaving all three out keeps a request clear of those rejected values.